**My understanding is that Claude can take translations down from the General Translation CDN as well as put them up. Have I got that right?**

That's correct. Through the General Translation connector, Claude can both publish and unpublish translations on the General Translation CDN, the platform's content delivery network. One safeguard applies here: the connector's tools that publish content ask for confirmation before they run, so a publish step waits for your approval. Claude's reach is also limited to the organizations and projects available to the General Translation account you signed in with.